**Decision guide: keeping or replacing a server in the Bio-Research plugin**

The Bio-Research plugin in Anthropic's anthropics/knowledge-work-plugins repository reaches research data sources and tools through MCP servers. Its `.mcp.json` file pre-configures specific servers, yet its CONNECTORS.md states that any MCP server in the same category works. The reason is that plugins are described as tool-agnostic, with workflows written in terms of categories (literature, clinical trials, chemical database and so on) rather than specific products. Plugin files mark each category with a placeholder that begins with `~~`.

**If the work calls for a chemical database** (`~~chemical database`), the included server is ChEMBL. A team that wants something else will find PubChem and DrugBank named as other options.

**If the work calls for drug target data** (`~~drug targets`), Open Targets is the included server. The other options are UniProt and STRING.

**If the work calls for a data repository** (`~~data repository`), Synapse comes included, and three alternatives are named: Zenodo, Dryad and Figshare.

**If the work calls for a lab platform** (`~~lab platform`), the situation is different. Benchling appears in the included column only as a placeholder, and its MCP URL is not yet configured. The table offers no other options for this category.

For any replacement, two conditions follow from the rule in CONNECTORS.md: the connection must be an MCP server, and it must belong to the category that the workflow refers to.